Vaults and workload authorization grants both give Claude Managed Agents agents access to outside services, by different means. A vault is a store of per-user credentials for third-party services. You register the credentials once, then reference them by ID when you create a session. A workload authorization grant is a signed, short-lived grant with a more specific use: the agent calls an OAuth-protected MCP server as itself, and you have no secret to store.